**Include your connectors** is one of three things that the publishing dialog box may display for a Sign in with Claude OAuth app (beta). It's where you choose connectors to submit with the app's review. The dialog box opens when you click **Submit for review** on the app's page in the Claude Console. It may also show **Prove your domain**, where you add the given TXT record to your DNS, click **Check**, and click **Continue** when the domain reads **Proven**. A checkbox to accept terms may appear too. Clicking **Submit for review** again sends the app.